**Q: I always set `temperature` on classification calls. Any reason not to keep doing that when moving from Claude Haiku 4.5 to Claude Haiku 5.5?**

Yes: it can make the call fail. On Claude Haiku 5.5, sampling parameters can return an error, and this is one of the breaking changes relative to Claude Haiku 4.5. Three parameters are affected: `temperature`, `top_p`, and `top_k`. The fix is to leave all three out of your Claude API requests, so swapping `temperature` for `top_p` or `top_k` is not a workaround. If you have a shared request builder or wrapper that adds any of them automatically, strip them there too before sending traffic to Claude Haiku 5.5.